**Where the Zoom plugin for Claude lists Team Chat endpoints**

Planning, building or debugging a Zoom integration that touches Team Chat calls for a dependable list of endpoints. The GitHub repository anthropics/knowledge-work-plugins holds a partner-built Claude plugin made for that kind of Zoom work, and it ships such a list. The inventory follows Zoom's official API Hub OpenAPI document for the Team Chat product area and presents itself as authoritative for those endpoints. It sits inside the Zoom plugin's rest-api skill under the name `references/team-chat.md`.